**Handing a credential to the Java client in code**

When your application already holds its Claude API credential and passes it in directly, the Anthropic Java SDK offers one builder method per credential type. A Developer API key goes to `apiKey()`:

```java
AnthropicClient client = AnthropicOkHttpClient.builder()
    .apiKey("my-anthropic-api-key")
    .build();
```

An access token is a different kind of credential. If Workload Identity Federation issued you one, for instance, it should be given to `authToken()` on the same `AnthropicOkHttpClient` builder.